**When archiving is worth its cost: compromised MCP tunnels in Claude Enterprise**

Archiving an MCP tunnel is a one-way action. An Owner selects **Archive** in the tunnel's three-dot menu under **Organization settings > Tunnels**, the tunnel's connections close, and there is no undo. The connectors that used the tunnel have to be added again afterward, with new URLs. The tokens aren't revoked by this action and need their own step.

Set against that cost is the risk from stolen credentials. Someone who has taken the connect token and a certificate's private key from the tunnel stack can stand up a proxy that Anthropic trusts, and from there read the organization's requests. The compromise response answers this by shutting the tunnel down and replacing it.

Where the intruder is suspected determines how widely the archive applies.

A suspected intruder in a cluster or host that runs the stack brings in each tunnel that has an install on that cluster or host.

A suspected intruder in an Owner's account or session also counts as a compromise case, but when that account is the only thing in doubt, the archive waits. Each tunnel is checked, and only a tunnel carrying an unknown certificate or token is archived. The later steps apply to archived tunnels alone. When the check finds nothing unknown on any tunnel, the Owner goes no further and informs the engineer who runs the stack.

The two situations can overlap. If a tunnel has been archived and an Owner's account could be compromised as well, secure the account first, then check each tunnel, and only then continue.